**Q: I found an old Claude Cookbook notebook about getting outputs longer than max_tokens. How does the trick work, and can I use it?**

That notebook is "Sampling responses from Claude beyond the max tokens limit," published May 8, 2024. The `max_tokens` parameter caps the length of one response, so a long answer gets cut off. The notebook gets past the cap with a prefill: you send another request ending in an assistant message that holds the content of the previous, truncated reply, and Claude continues from there.

You can use it only with Claude Haiku 4.5 (`claude-haiku-4-5`), a legacy model. The notebook runs on that model because it is the only one that accepts assistant-message prefill. Current models answer such a request with a 400 error.